Whether Anthropic receives a chart version from a Claude Enterprise MCP tunnel depends on the deployment method: it is included only for Helm. The rest of what the tunnel client sends on connecting is the same either way. That set consists of the tunnel ID, the version of the tunnel client, the version of the proxy, and the names the organization gave its routes, with `docs` as an example of a route name.